Sign-in and user provisioning deserve attention before a university configures its account, in part because enforcing single sign-on (SSO) affects people who already have Claude accounts under a university email. Three topics make up the advance review: what to consider before enabling SSO and JIT/SCIM provisioning, how to set up SSO, and how to set up JIT or SCIM provisioning. Administrators should cover all three before setting up Claude for Education.